**The Blocked sensitivity labels setting in claude.ai**

Blocked sensitivity labels is the claude.ai setting that turns on sensitivity label blocking, a public beta for Claude Enterprise plans announced by Anthropic on November 18, 2026. It is found under Organization settings > Data and privacy > Blocked sensitivity labels. An Owner enables it by connecting a Microsoft tenant and adding Microsoft Purview labels. The person who makes the connection needs one of the Microsoft admin roles listed in the Help Center article.